**Lookup by requirement: backend and systems integration with Zoom**

An engineer connecting Zoom to other systems can map each requirement to a guide in the use-case index of `zoom-general`, the cross-product skill of the partner-built Zoom plugin in anthropics/knowledge-work-plugins.

**"We have not chosen between Zoom's APIs and MCP."** The guide at `use-cases/apis-vs-mcp-routing.md` selects API-only, MCP-only, or hybrid routing by official Zoom criteria. The skill calls the APIs deterministic and MCP AI-driven.

**"Code must manage meetings."** "Meeting Automation" handles programmatic creation, updates, and management. If users must be provisioned in the same flow as scheduling, "User and Meeting Creation" fits.

**"We fetch a meeting and then follow its events."** "Meeting Details with Events" combines REST retrieval with webhook event streams, and "Retrieve Meeting and Subscribe Events" joins a REST meeting fetch with event subscriptions.

**"The work is distributed."** "High-Volume Meeting Platform" gives concrete fallback patterns for meeting creation and event processing.

**"Our backend is Node.js."** "Rivet Event-Driven API Orchestrator" uses Rivet for webhook handling and API orchestration together.

**"The CRM needs Zoom Phone."** "Zoom Phone Smart Embed CRM Integration" links Smart Embed events and Phone APIs to CRM workflows with migration-safe data handling.

**"Clients need checking before launch."** "Probe SDK Preflight Readiness Gate" runs browser/device/network diagnostics ahead of meeting or video session workflows.

**"Contact Center is involved."** One guide feeds its signals into external systems, and another covers event-driven engagement state and safe context switching in Contact Center apps.

**"Virtual Agent is involved."** One guide automates knowledge-base ingestion by web sync or custom API connector, and another deploys campaign-based chat on a website and in Android/iOS WebView wrappers.